Each week, Aisha begins her metrics session by explaining again what her company counts as an activated user and how she wants the write-up organized. She keeps that explanation in a note and pastes it in every time.

Claude Cowork offers a more durable arrangement for anyone who writes a metrics narrative weekly. Aisha already uses a working folder, the folder on her machine that holds her analytics exports and changelog, which Claude reads from and writes the narrative and chart images back to. She can create a project from that folder. With a project, her metric definitions, her instructions and memory stay attached, so they are in place the next time she asks Claude to explain what happened to the activation funnel and why.